The developer of a homebrew-recipe assistant on the Claude API has tried to save money twice. First he chose a model at its default effort and adjusted effort from there. Now he plans a script that runs his eval on every pairing of model and effort.

Both approaches deal poorly with the configuration that is frequently cheapest: a stronger model at lower effort. Fixing the model first means that pairing is never tried. Running every combination does find it, but only after paying for all cells, most of them in the expensive corner. The better procedure treats model × effort as one surface and searches it with a staircase walk. Tiers form the rows, effort notches form the columns, and the walk starts top-left and traces the boundary of cells that clear a quality floor registered beforehand, skipping the expensive corner.